# Incident review: blank product taglines after a model switch

**Summary.** A service that writes one-line taglines through the Messages API was pointed at `claude-haiku-5-5` in place of `claude-haiku-4-5`. Nothing else in the request changed, and some taglines came back blank or clipped.

```json
{
  "model": "claude-haiku-5-5",
  "max_tokens": 60,
  "messages": [{ "role": "user", "content": "Write a tagline for a folding bicycle." }]
}
```

**Cause 1: thinking was on.** The request has no `thinking` field. Claude Haiku 5.5 runs such a request with adaptive thinking, a mode that stays on unless `thinking: {"type": "disabled"}` is sent. A response can therefore open with a thinking block, and the service read the first content block as the tagline.

**Cause 2: thinking used the limit.** On Claude Haiku 5.5, thinking tokens count toward `max_tokens`. With so small a limit, some responses ended with `stop_reason: "max_tokens"` before any text had been written.

**Cause 3: the limit was sized for the old model.** The same text counts as more tokens on Claude Haiku 5.5 than on Claude Haiku 4.5, so 60 tokens hold fewer words and equivalent output can be cut off. The dashboard's higher `usage` numbers had the same origin.

**Fixes.**

1. The parser now finds content blocks by their `type` field and ignores position.
2. `max_tokens` was raised so that thinking and the tagline both fit.
3. The request now sets `output_config.effort`, the control for how much Claude Haiku 5.5 thinks. This workload ran without thinking on Claude Haiku 4.5, so a lower effort level was chosen. At a lower level the model thinks less and can skip thinking altogether on simpler requests.